Noticing that hikers pause for long stretches, the developer of a trail-journal companion adds an upgrade step: when a user seems about to go quiet, the app resends the same stored prompt with a longer lifetime requested, expecting an hour of cover.

Prompt caching on the Claude API doesn't treat that read as an upgrade. The entry was written with the default 5-minute TTL (time to live). A request that reads such an entry restarts its 5-minute lifetime, even if that request now sets `"ttl": "1h"`:

```json
"cache_control": {"type": "ephemeral", "ttl": "1h"}
```

The resend therefore buys five more minutes on the existing entry. For chats whose users might not respond within 5 minutes, the extra-cost 1-hour setting should be on the request that writes the entry, and the write shows in `usage.cache_creation.ephemeral_1h_input_tokens`.